**Q: I installed `document-skills` from the anthropics/skills marketplace in Claude Code. Don't I need some special activation command before the PDF skill will do anything?**

No special command is needed. The README of Anthropic's anthropics/skills repository says that after installing the plugin, you can use a skill just by mentioning it. A skill is a folder of instructions, scripts and resources that Claude loads dynamically for a specialized task. With the `document-skills` plugin installed, the README's example request to Claude Code is: "Use the PDF skill to extract the form fields from `path/to/some-file.pdf`". You would replace that placeholder path with the location of your own PDF file.